**Q: My MCP App works, but it looks pasted into Claude. I've got lots of differently rounded cards crammed tightly together. What should I change?**

Two things stand out: borders and spacing. An MCP App is an interactive interface that appears inside a Claude conversation, and it feels native to the surrounding UI when it sticks to a small set of corner radii and border thicknesses. Cut your many rounding values down to a few and reuse them.

For spacing, give content generous padding and put related items into logical groups. Weigh how much information you pack in against how readable it stays, and let that balance shift with the constraints of the viewport.